A freelance developer, Luis, adds a security scan to a client's repository, pastes in a key he made quickly, and watches the job fail with HTTP 400.

One documented cause fits: for the Claude Security GitHub Action, from the Claude Security plugin for Claude Code, an unscoped key fails the job with HTTP 400. Unscoped keys aren't limited to one workspace.

Luis makes a new key the way the plugin's CI documentation describes:

1. Create a Claude API key in the Claude Console. The recommendation is a standalone workspace for this job alone, with a monthly spend limit, rather than the Default Workspace.
2. Scope the key by selecting the workspace in its form.
3. Save it as the repository secret `ANTHROPIC_API_KEY`, under **Settings** → **Secrets and variables** → **Actions**.

The documentation recommends Workload identity federation over a key, since it keeps no secret in the repository.